**My logs from the Zoom Windows Meeting SDK show breakout room error 4 on one run and 5 on another. I take it both have to do with uploading the room list, one in progress and one failed?**

That reading is right. Both codes concern the BO list, where BO stands for breakout room. Code 4 is `BOControllerError_BO_LIST_IS_UPLOADING`, and it means the BO list is being uploaded. Code 5 is `BOControllerError_UPLOAD_FAIL`, and it means the BO list upload failed. So 4 describes an upload that is under way, and 5 describes one that did not succeed.